**Keeping a key pressed for a while in the Claude beta browser toolset**

When a key or chord has to stay down for a period of time before being let go, the Claude beta Messages API's browser toolset offers an action separate from the ordinary `key` press. No new notation is involved: names like "Escape" and chords joined with "+", such as "cmd+shift+p", follow the `key` action's conventions. The timed version is named `hold_key`.